**I set `ANTHROPIC_DEFAULT_MODEL` for our Claude Code deployment and figured that covered everything. Will the `opus` alias stay on the same model after upgrades too?**

That takes a different set of variables. `ANTHROPIC_DEFAULT_MODEL`, which requires Claude Code v2.1.236 or later, governs the model that new sessions start on. Alias resolution is controlled by the `ANTHROPIC_DEFAULT_*_MODEL` variables, such as `ANTHROPIC_DEFAULT_OPUS_MODEL` for `opus`. Aliases like `opus` and `sonnet` otherwise resolve to models built into each Claude Code version, so an upgrade can point them somewhere new without producing an error. Set the variable for each alias your developers use to keep it constant. When you add a new Claude model at your LLM gateway and you distribute these default-model variables, update the managed settings as well.